**I'm looking at adding SpecSheriff to Claude and want to know what comes in the box. Is it just a handful of skills?**

Skills are the largest part, but there is more. The SpecSheriff plugin, a spec-anchored development plugin in the Claude marketplace, lists three kinds of contents. First is a component named Specsheriff that runs on your computer. Second are seven skills: `spec`, `spec-adopt`, `spec-doctor`, `spec-init`, `spec-remove`, `spec-review` and `spec-settings`. Third are three hooks, named `PostToolUse`, `PreToolUse` and `SessionStart`. Counting it up, you get one local component, seven skills and three hooks when you add SpecSheriff.